# Annotated log: what a Security posture comparison job writes

Below is the output of a job that compares the Security posture endpoint's current results with the attestation activities that a SIEM stored from the Compliance API Activity Feed. Run 1 is the first run for the organization, meaning the first time the endpoint returned a 200 for it. Row numbers refer to the check's decision table.

```
run=1 control=directory_sync_enabled    row=1   verdict=Match
run=1 control=allowed_invite_domains    rule=S4 set aside
run=1 control=oauth_conditional_access  row=10  verdict=Look into
run=2 control=oauth_conditional_access  row=5   verdict=Expected
```

**Line 1.** The SIEM holds an `attested` activity with `accepted_risk`, created at `2026-10-20T15:04:00.220114Z`. The response carries that time as `attested_at`, with `state` `in_force` and `status` `failed_check_accepted_risk`, which pairs with `accepted_risk`. The two sources agree.

**Line 2.** No activity is stored, `attestation` is `null`, and `status` is `descriptive`. Rule S4 skips entries with that status before any comparison.

**Line 3.** The response includes an `attestation` whose `state` is `review_due`, and the SIEM has nothing for the control. The job records a placeholder, which is a stand-in for what one of the two sources lacks. Since this is the first run, it is stored immediately and nobody reviews it. The job writes it somewhere separate from the stored activities.

**Line 4.** The endpoint returns what it returned the day before, but the comparison now has the run 1 placeholder on the SIEM side. That puts the control in row 5, which covers an attestation whose time matches but which is not in effect. The team acts on `review_due` a single time, without waiting for an activity.